A staff attorney at a legal aid office and a lawyer at a state agency have the same complaint about setup wizards: they assume a corporate chain of command. Neither reports to a general counsel at a company.

The cold-start-interview skill of the ai-governance-legal plugin (Anthropic's claude-for-legal repository) offers both of them the practice setting "Government / legal aid / clinic," which promises questions about supervision structure and any restrictions on practice. It then treats them differently. Legal aid and clinic users are routed toward a supervision-model framing in Part 4 of the interview, where escalation is covered. The questions there are who supervises and when a matter goes up to the supervising attorney. For government users, Claude is told to adapt and ask who inside the agency or office owns approval above the attorney's authority.